One sign-in per member is what to expect when an MCP server that uses OAuth sits behind a Claude Enterprise MCP tunnel. A new hire who wants to use the server signs in to it personally, as each colleague did before. The reason is a limit on tunneled servers: a tunnel doesn't support auto-connect with Enterprise Managed Auth.